The monthly Claude API credits included with Claude Max, Ultra, and Team plans pay for usage in a linked Claude Console organization, but they leave Claude Platform rate limits and spend limits working as they normally do. Any usage that these credits pay for is counted toward the organization's monthly spend cap. A request covered by included credits therefore moves the organization closer to its cap.